A merge that drops something useful is a reasonable worry before reorganizing agent memory. Claude Managed Agents handles it by leaving the supplied store unchanged and writing all curation results elsewhere. A poor result can be thrown away after review, at no loss to the agent's existing entries. The job with this behavior is a dream (research preview on the Claude API), and the separate destination is its output memory store.